**`NotFoundException` and `AnthropicNotFoundException` open the Java and C# chains**

`NotFoundException` (Anthropic Java SDK) and `AnthropicNotFoundException` (Anthropic C# SDK) catch a 404 from the Claude API and take the first position. The 429 class comes second: `RateLimitException` in Java, `AnthropicRateLimitException` in C#. Each chain closes with the base class of its SDK, shown last in the code below.

```java
try { /* Claude API call */ }
catch (NotFoundException e) { }
catch (RateLimitException e) { }
catch (AnthropicServiceException e) { }
```

```csharp
try { /* Claude API call */ }
catch (AnthropicNotFoundException) { }
catch (AnthropicRateLimitException) { }
catch (AnthropicApiException) { }
```